**Handling `agent.custom_tool_use` events (Claude Managed Agents)**

`agent.custom_tool_use` marks a call that the agent makes to one of its custom tools during a Claude Managed Agents session, meaning one run of the hosted agent. Runtime code must handle each occurrence of the event. The handler sits in the same event loop as the other required mechanics, which include answering `ask` tool calls with `user.tool_confirmation` and breaking on `session.status_terminated` or on `session.status_idle` with a `stop_reason` other than `requires_action`.